**Q: We run Claude Code through a Claude apps gateway and I see errors mentioning "upstream." Which ones belong together?**

On a Claude apps gateway session, Claude Code can show a group known as upstream error messages:

- `upstream rejected the request`
- `request too large for this upstream`
- `upstream rate limit exceeded`
- `all upstreams failed (N attempted)`

In the last one, `N` stands for the number attempted.

One more message also appears on gateway sessions but sits in a different category: `capability_rejected: prompt_too_long` is a request error, grouped with messages like `Prompt is too long`. Note that `request too large for this upstream` counts as an upstream message, even though its wording resembles the request error `Request too large`.